Fifteen different job profiles at Block, from sales, design and product to customer success, operations and beyond, had taken up the same internal AI agent when Anthropic wrote its case study of the company. Active users numbered about 4,000 out of a workforce of 10,000. The agent was codename goose, Block's open source tool, with Claude on the Databricks Data Intelligence Platform as its default model.